# Briefing: availability facts to confirm before planning around Resumable Messages

A team that wants long Claude turns to continue across several requests, using a resumption token returned when a turn stops, needs three answers first: whether its platform offers Resumable Messages, whether its model supports it, and under which terms it runs.

**Terms.** The feature is in beta and is tied to the beta header `resumption-2026-10-08`, which requests on cloud platforms must send as well. It is provided under the customer's agreement with Anthropic, such as the Commercial Terms of Service, together with the Beta Services section of the Service Specific Terms.

**Platforms, all in beta.**

| Platform | Condition |
|---|---|
| Claude API | None |
| Claude Platform on AWS | None |
| Amazon Bedrock | Not in AWS GovCloud |
| Amazon Bedrock (`bedrock-runtime`) | InvokeModel only, streaming or not; no Converse; not in AWS GovCloud |
| Microsoft Foundry | None |
| Claude Models on Google Cloud | Anthropic managed and Google managed |

**Models.**

- Fable: `claude-fable-5-2`, `claude-fable-5-1`, `claude-fable-5`
- Mythos: `claude-mythos-5-2`, `claude-mythos-5-1`, `claude-mythos-5`
- Opus: `claude-opus-5-6`, `claude-opus-5-5`, `claude-opus-5`, `claude-opus-4-8`
- Sonnet: `claude-sonnet-5-6`, `claude-sonnet-5-5`, `claude-sonnet-5`
- Haiku: `claude-haiku-5-5`

**Gaps on Amazon Bedrock.** Two limits affect planning on both `bedrock-mantle` and `bedrock-runtime`. Work submitted as a batch inference job receives no resumption token and can't send one, so those requests can't be resumed this way. Message threads are absent from Amazon Bedrock altogether, and turning Resumable Messages on or off makes no difference to that.

A plan built on `claude-sonnet-5-6` through InvokeModel outside GovCloud meets these conditions. The same plan fails them if it moves to Converse or to a batch inference job.